**Q: We're on Slack Enterprise Grid and `@Claude` has gone quiet in every single workspace. My instinct is to uninstall the app and start from scratch. Is that the fix?**

Uninstalling isn't needed. On Enterprise Grid, an earlier Claude in Slack install can lose its connection, and `@Claude` then stops responding in every workspace. The remedy is a reinstall that refreshes the existing install without uninstalling it.

After the reinstall, send this again in a channel of the workspace:

```
@Claude connect
```

That gives you a new code. Use the new code to pair the workspace with your Claude organization for Claude Tag, the version that replaces the earlier Claude in Slack.